**Where to test an MCP App's app tools**

To check that Claude can call the tools your MCP App registers in its view (its app tools), test on the web, in a conversation that uses the unified Claude experience, where chat and Cowork are combined. If the message box offers a choice between **Chat** and **Cowork**, your account lacks that experience. On a Team or Enterprise plan, the person to ask is an Owner or Primary Owner, who controls it under **Organization settings > Capabilities** with the setting named **Chat and Cowork unified**.